**Q: I'm finishing our Claude Desktop on 3P policy and have a few leftovers: incognito chats, keep awake, Developer Mode and location. Do they have keys?**

Each one has its own managed-configuration key in Claude Desktop on 3P (third-party):

- `incognitoChatsEnabled`: Allow incognito chats
- `keepAwakeEnabled`: Allow keep awake
- `developerModeEnabled`: Allow Developer Mode
- `locationMetadataEnabled`: Location metadata

The text after each key is its name in the app. All four are in the Capabilities category and carry the Admin Console badge, so they also work with Admin Console deployments. They follow the general rule for keys as well: set them in an MDM profile or the local configuration file, or return them from a bootstrap server, unless a key's label says otherwise.